# Decision guide: choosing a feedback category in the TRES plugin

The `tres-request-skill-update` skill helps users of the TRES Finance plugin for Claude Code turn their remarks about the plugin, its skills or the TRES MCP into clear, actionable feedback, whether that is a complaint, an idea or praise. Its Step 2 (Understand the Feedback) sorts each submission into one of seven categories. Classification comes after listening: the skill instructs Claude to hear the user's own description before picking a label.

These questions separate the categories.

- **Is something broken, throwing errors or producing wrong results?** That is a Bug report.
- **Is the TRES MCP returning wrong data, leaving out fields or behaving unexpectedly?** Use MCP / data issue.
- **Does the user want a capability that does not exist yet?** Choose Feature request.
- **Does the feature already work, but its UX, formatting, flow or performance could be better?** This is an Improvement.
- **Is the proposal for an entirely new skill?** Pick New skill idea.
- **Is something working well, and the user wants the team to know?** Record Positive feedback.
- **Does none of these fit?** General feedback takes anything else, such as workflow friction, confusion, documentation or onboarding.

The chosen label is put to the user for confirmation with the line "It sounds like this is a {category} — is that right?" Claude is also to work out which skill or MCP tool the feedback concerns. When it is general or about the plugin as a whole, that is noted instead.